**Where events sit among the MCP primitives**

SEP-3415, the Events Extension proposal for the Model Context Protocol (created 2026-10-05, status Final), lets a client subscribe to things that happen in an upstream system, such as a GitHub push or a PagerDuty incident. As a Final SEP it records the design as accepted, and the current MCP specification holds the authoritative requirements.

*Resources.* Events form their own primitive. They are meant for domain-specific occurrences that do not map to a specific resource. The notification `notifications/resources/updated` keeps working as before. A server MAY implement resource watching through events, but the two mechanisms stay independent.

*Tools.* Events meet tools at the application layer: an event arrives, the agent reasons about it, and it may call tools in response. The extension prescribes no wiring between a given event and a given tool. It also has no mechanism for one server's events to trigger another server's tools, because cross-server routing is an application and orchestration concern.

*Sampling.* An event may lead to LLM reasoning, but the client chooses whether to invoke the model. The server that emitted the event has no control over that choice.

*Prompts.* Event-bound prompts are prompt templates designed to be instantiated when a specific event fires. SEP-3415 defers them to a future version.

The step from a delivered event back into the model is the subject of a different proposal. SEP-2495 (Event-Driven Tool Invocation) addresses how a server-pushed event re-enters the LLM, which is the application-layer step that SEP-3415 leaves to the client. The two proposals are complementary.